**I learn best from numbers. Walk one Claude coordinate all the way back to the original?**

Take an A4 page uploaded at 1075x1520 to a standard-resolution-tier model. It is resized to 924x1307, and Claude returns a table corner at (462, 653.5) in that smaller image. In Python:

```python
import math

def count_image_tokens(width, height):
    return math.ceil(width / 28) * math.ceil(height / 28)

def resized_size(width, height, max_edge=1568, max_tokens=1568):
    def fits(w, h):
        return (
            math.ceil(w / 28) * 28 <= max_edge
            and math.ceil(h / 28) * 28 <= max_edge
            and count_image_tokens(w, h) <= max_tokens
        )

    if fits(width, height):
        return (width, height)
    if height > width:
        resized_h, resized_w = resized_size(height, width, max_edge, max_tokens)
        return (resized_w, resized_h)
    aspect_ratio = width / height
    lo, hi = 1, width
    while lo + 1 < hi:
        mid = (lo + hi) // 2
        if fits(mid, max(round(mid / aspect_ratio), 1)):
            lo = mid
        else:
            hi = mid
    return (lo, max(round(lo / aspect_ratio), 1))

def to_relative_coordinates(x, y, original_width, original_height,
                            max_edge=1568, max_tokens=1568):
    resized_w, resized_h = resized_size(
        original_width, original_height, max_edge, max_tokens
    )
    return (x / resized_w, y / resized_h)

rel_x, rel_y = to_relative_coordinates(462, 653.5, 1075, 1520)
print((rel_x * 1075, rel_y * 1520))  # (537.5, 760.0)
```

Dividing 462 by 924 and 653.5 by 1307 gives 0.5 on both axes. Multiplying by the upload's width and height puts the corner at (537.5, 760.0) on the original. These numbers assume the standard-tier defaults. High-resolution-tier models need `max_edge=2576` and `max_tokens=4784`.